**Release status of MCP tunnels**

MCP tunnels have research preview status on Claude Platform. The feature, which routes traffic to MCP servers in a private network, is gated by an access request: fill in the form at `claude.com/form/mcp-tunnels` in order to try it. Claude Enterprise has its own separate guidance on MCP tunnels, so the Claude Platform instructions are not the starting point for that product.